Three to five talking points and two to three likely objections or topics make up the core of what a seller receives ahead of a call. Every talking point rests on a particular signal, and it is linked to the seller's product when Claude has company context, meaning knowledge of what the company sells and who buys it. An objective (discovery, demo, expansion, renewal or QBR) and a recommended outcome complete the set. Step 4 of call-prep, a skill in the Common Room plugin, defines these four items.